An organization that wants Anthropic to keep no copy of its Claude Code prompts and model responses once each response has been delivered is looking for Zero Data Retention, abbreviated ZDR. Session content is handled in real time and is then not stored, unless legal compliance or combating misuse requires keeping it. ZDR for Claude Code is offered on Claude for Enterprise, and only qualified accounts can get it.